An operations lead at a small logistics company is looking over next year's budget and sees that subscriptions for software and AI services keep growing. She already works in Claude and wonders whether something she can plug into it deals with the cost of those agreements.

Tropic is listed for this purpose in the Claude marketplace on claude.com, under plugins, at https://claude.com/marketplace/plugins/tropic. Its tagline reads "Save money on Software + AI contracts". She would connect Tropic to Claude through the listing's "Add to Claude" option, which opens in a new tab. The listing explains the tagline with a claim about price comparison: connecting Tropic to Claude lets a user benchmark their pricing against $18B+ in verified technology transactions.